Gaps in a state's main billing documents are noted in `state-policy/STATES.md`, the fraud-detection skill's Medicaid policy checklist in Anthropic's healthcare plugin. A 29-chapter fee-for-service manual, one PDF per chapter, has no standalone lab chapter and is paired with the AMPM for coverage policy; this is Arizona's AHCCCS FFS Provider Billing Manual. A single accordion page of 176 dated PDFs belongs to a state where non-emergency medical transportation (NEMT) is brokered and DSHS, not HCA, handles personal care and home- and community-based services (HCBS); these are Washington's HCA Apple Health billing guides.